An estimated $5-6 billion a year is what Uber's customer service automation platform saved the company, per an Anthropic case study. People who built that platform noticed that businesses saw support mainly as a cost burden and defaulted to hiring more agents instead of investing in technology. They believed AI could make support a strategic asset, and they founded Kodif, whose co-founder and CEO Chyngyz Dzhumanazarov says most companies treat support as "a necessary evil."